# Decision guide: is Claude in Amazon Bedrock the right setup, and which endpoint?

**Should Claude usage land on the AWS bill?** Claude in Amazon Bedrock fits a team that wants this. Calls are made from the team's own AWS account using an AWS sign-in, and nobody needs an Anthropic API key.

**Is this a new app?** Amazon Bedrock has two endpoints, meaning web addresses for reaching Claude: bedrock-runtime and bedrock-mantle. For new work, weigh bedrock-runtime first. It is AWS's recommendation for most new apps, and some Claude models are offered nowhere else in Bedrock.

**Who administers the AWS account?** For bedrock-mantle with sign-in through IAM Identity Center (AWS's sign-in service), access is set up by the account's admin. The admin creates a permission set, which holds the policies listing what a role may do, and attaches the AWS managed policy `AmazonBedrockMantleInferenceAccess`. The admin then assigns it to the developer in the account that will make the calls. That assignment produces a role in the account with a name taken from the permission set. A developer who is not the admin has to pass these steps to whoever is.

**Is there sample code to reuse?** Python samples that call `anthropic.Anthropic()`, like several in the Claude Platform 101 course, can be pointed at bedrock-mantle by changing the import, the client line and the model ID:

```python
from anthropic import AnthropicBedrockMantle

client = AnthropicBedrockMantle(aws_region="us-east-1")
```

The model ID for Claude Sonnet 5 becomes `anthropic.claude-sonnet-5`. Check each sample's features first, since some of them use capabilities that Claude in Amazon Bedrock does not support.